The **Code** tab of the Claude Desktop app can use Google Cloud's Agent Platform (formerly Vertex AI), but its setup differs from the standard procedure for configuring Claude Code with Agent Platform. Who does the work depends on who installed the app. When an organization installed the Claude Desktop app, the user asks an administrator to configure the app for Agent Platform. When the user installed it personally, the user follows the single-machine setup steps and enters the connection and model values for Agent Platform.